**Finance doesn't want to hand over a full set of numbers for the Anthropic application our vendor linked us to. How much is needed, and what else is on the identity and legal side?**

One figure is enough, provided it's publicly available and you give its source. It can be revenue, valuation, funding raised, or number of employees.

The application in the Verification Portal, Anthropic's site for applying to programs, also needs these from Legal: the legal name and addresses; the registration country, number, and date; and the majority owner, with any record of ownership. You personally supply a government ID and a selfie, unless your identity is already verified in the portal. Ask other teams early, since most answers come from them. Universities and public bodies give different details.